# Counting tunnel clients: the arithmetic of a multi-cluster MCP tunnel in Claude Enterprise

Three is the number to plan around. A Claude Enterprise MCP tunnel may be served from several clusters or hosts, each running a separate install of the tunnel stack, but all of those installs together may run no more than three tunnel clients. A Helm pod counts as one tunnel client, and so does a Docker Compose host.

On Helm, the number of pods in a cluster comes from `gateway.replicaCount`, which is 2 unless you change it. The table shows how some layouts add up.

| Layout | Tunnel clients | Within the limit? |
|---|---|---|
| One cluster at the default | 2 | Yes |
| Two clusters, both at the default | 4 | No |
| Two clusters, set to 2 and 1 | 3 | Yes |
| Three clusters, each set to 1 | 3 | Yes |

The second row is the trap. A team that adds a cluster so that the tunnel keeps serving when one cluster stops, or so that it can add an install and then remove the old one, overshoots the limit by accepting the default twice.

The order of work for a new cluster is therefore:

1. Satisfy the Helm prerequisites for the new cluster, which include its own IP allowlist entry and its outbound connections.
2. Decide the count for every cluster. Where an existing cluster's count changes, apply the change in that cluster.
3. Start in a new directory and go through the Helm setup from beginning to end, using the count chosen in step 2. Steps that differ for another install of an existing tunnel are marked as such in the Helm setup.